**Timeline of a quote, from request to counteroffer**

This sequence follows the `quote-build` skill in the Claude for Manufacturing plugin.

**The request.** Someone says "price this job," "quote this RFQ," "build the quote" or "what should we charge." The skill produces a make-to-order quote from three bodies of evidence, which are the intake form, comparable prior jobs and cost history, and each number is traced to its origin.

**Before pricing.** Claude is told to flag capability first.

**Estimating hours.** Machine hours per operation are drawn from a labelled ladder. Current routing is the first rung, followed by actuals from closed jobs, then the confirmed design, and finally first principles. At no rung are setup and run merged. A superseded routing is displayed without ever being priced, and `probable_standard` cannot outrank the third rung.

**Before promising delivery.** The date is checked against real shop load, which comes from a planning export in CSV or XLSX form in the Microsoft 365 folder. The skill forbids quoting a date blind.

**Assembly.** Claude puts together both a customer quote and an internal cost-basis sheet. Rates are shown on the internal sheet alone. Hours, ranges, rates, paths and basis labels are all kept out of the customer's document.

**The counter.** "The customer came back on price" is also one of the skill's intended requests. Claude revises the existing quote in place and keeps a change record of what changed and why. It is told never to issue a second quote and never to reopen CAD.